To inspect the JavaScript that Claude wrote to call tools in Claude Code, a user presses Ctrl+O, which shows the code. The tool calls themselves also remain visible, even though the code makes several of them in a single step. Both points hold for an experimental feature that is off by default and supports Claude Opus 5.5, Claude Sonnet 5.5, Claude Haiku 5.5, and Claude Fable 5.2. Anthropic announced that feature on November 12, 2026, as Code Mode.